Three Claude Cowork plugins (bundles of skills) landed on an IT administrator's desk this week. One is a niche helper for event planners, one is broadly useful for writing status updates, and one runs a check that everybody must do identically. She doesn't want to treat them all the same.

As owner of the organization's private marketplace, the admin-managed catalog of company-approved plugins, she chooses at publish time how each plugin lands for everyone else. There are three options:

- **Available to install:** it appears in the company Directory, and people install it if they want it.
- **Installed by default:** it is already installed for everyone, and they can turn it off.
- **Required:** it is installed and stays on.

The event planning helper suits the first option, the status update plugin suits the second, and the uniform check suits the third.